Microsoft Foundry settings in the `ant` CLI are overridden by Claude Platform on AWS settings, and those in turn are overridden by Google Cloud settings. Above all three cloud configurations sit `ANTHROPIC_API_KEY`, an auth token and a profile chosen with `--profile`. A shell that exports both `ANTHROPIC_API_KEY` and `ANTHROPIC_AWS_WORKSPACE_ID`, for instance, ends up using the API key. The command that reports the active choice is:

```sh
ant auth status
```